**Besides stability, is there any payoff to pinning a custom Agent Skill version? We lean heavily on prompt caching with the Claude Messages API.**

Yes, pinning also protects the cache. Each Skill's name and description reach Claude through the system prompt, so the description sits inside the prefix that prompt caching reuses. If your `container` entry says `"version": "latest"`, publishing a new version that changes the Skill's description can invalidate that cached prefix, even though your request code is untouched.

Referencing a fixed version ID such as `skver_01AbCdEfGhIjKlMnOpQrStUv` keeps newly published versions out of those requests. Pair the pin with a consistent Skills list, in a consistent order, since changing the list breaks the cache too.